**Q: None of the example remote MCP servers in Anthropic's docs cover the service I want Claude to use. Is that list everything there is?**

It isn't. Those entries are only examples of third-party remote MCP servers designed to work with the Claude API. Hundreds more MCP servers, which provide services and tools through the MCP protocol, can be found on GitHub at https://github.com/modelcontextprotocol/servers, so look there for your service. If you find a remote server that you want to use with Claude through the MCP connector, connect only if you trust it. Review its security practices and terms first, then read its documentation, get the required authentication credentials, and follow its own connection instructions.